Reading the project's code, changing it, writing tests and running commands to check the result are what Claude does after the remote environment of a Claude Code cloud session has been prepared. Supervision is optional during this stage. A user who wants to see how far the task has come, or to steer it, can do so through the web interface.